**Two-value choices for sort order, inference geo and speed**

Sort order, inference geo and speed each come down to a pair of lowercase strings in the beta organization Analytics API of the Claude platform. The pair `"asc"` and `"desc"` makes up `BetaAnalyticsUsageCostSortOrder`. The pair `"global"` and `"us"` makes up `BetaAnalyticsUsageCostInferenceGeo`. The last pair, `"fast"` and `"standard"`, makes up `BetaAnalyticsSpeed`, the only one of the three names without `UsageCost` in it.